Every month-end, a finance team's one developer, Tunde, pastes figures from the financial statements into a workbook, rebuilds the charts, then redoes everything as slides and a report for leadership. Claude's Excel, PowerPoint and PDF Skills fit this job. They are the Skills that let Claude create those file types, with the IDs `xlsx`, `pptx` and `pdf`.

The Claude Cookbook notebook "Claude Skills for financial applications" (October 15, 2025) demonstrates financial dashboard creation with all three: multi-sheet Excel models with formulas and charts, executive PowerPoint presentations, and professional PDF reports. It uses Python, Anthropic SDK 2.0.0 or later, an Anthropic API key and `claude-sonnet-5-5`.

Tunde writes a prompt describing the sheets, slides or report, and selects the matching Skill with an entry like this one for Excel:

```python
[{"type": "anthropic", "skill_id": "xlsx", "version": "latest"}]
```

The notebook assumes he has completed Notebook 1, "Introduction to Skills".